A publishing house keeps a wiki page explaining what each of its home-defined access levels in Claude Enterprise (claude.ai) allows. The page goes stale whenever an admin edits a definition, and a developer wants to generate it from live data.

These access levels are custom roles, and the Admin API reads them through three endpoints:

```text
GET /v1/organizations/rbac_roles
GET /v1/organizations/rbac_roles/{rbac_role_id}
GET /v1/organizations/rbac_roles/{rbac_role_id}/permissions
```

The first lists the organization's custom roles and the second reads one by ID. The third returns the permissions that the role grants, which is the content the wiki needs. His generator lists the roles, then requests permissions for each role ID.

An Enterprise Admin API key with `read:members` is accepted by these endpoints, and so is one with `read:org_audit`. They exist only for Claude Enterprise and are read-only, so they report definitions without editing them.